Knowledge of fundamental analysis and estimate interpretation is kept in a skill of the partner-built LSEG Financial Analytics Plugin named **equity-research**. The command that points to this skill is `/research-equity`, found in Anthropic's `anthropics/financial-services` GitHub repository. A user invoking it sees a hint for two arguments, a ticker and a period:

```
<ticker e.g. AAPL> [period e.g. FY2024-FY2026]
```

An invocation that follows the hint's own examples would read `/research-equity AAPL FY2024-FY2026`.